An HR software team wants to test its Claude-powered job-description writer before an afternoon release meeting. Someone guesses the 200 test cases will finish in ten minutes or so, because each response feels quick in the app.

Run time for a Claude eval is never estimated from intuition. The method is to time the pilot, a trial run on a handful of inputs, from end to end and scale that wall-clock time (real elapsed time) by the ratio of total cases to pilot cases:

```
(pilot wall-clock) × (N cases / M pilot cases)
```

Suppose the team's pilot covered 10 cases and took 4 minutes. The full set of 200 then projects to 4 × (200 / 10) = 80 minutes. That measured figure is the Z in the go-ahead message, "N cases × R reps on `<model>`, ~Z minutes", which gets a yes before the run starts.